A QA tester is writing up results from a sample support chatbot and needs to record which model answered. He never touched the model picker during his session and wants to know what the app starts with.

In the Claude Customer Support Agent quickstart from Anthropic's anthropics/claude-quickstarts repository, a state variable named `selectedModel` controls the currently selected model. The README shows it initialized this way:

```typescript
const [selectedModel, setSelectedModel] = useState("claude-haiku-4-5-20251001");
```

That ID belongs to Claude Haiku 4.5, which makes it the default, so if the code is unchanged his session ran on Claude Haiku 4.5. Switching happens in the UI through a dropdown component that updates `selectedModel`. For a second round of tests he could use that dropdown to move to Claude Sonnet 4.6 (`claude-sonnet-4-6`), the other model listed in the `models` array in `ChatArea.tsx`.